To hand an identity token to an Anthropic SDK so that it can be exchanged for a Claude API access token through Workload Identity Federation, use the option named for your language. Go code uses `option.WithFederationTokenProvider()`, Rust code uses `.identity_token()`, and Java code uses `IdentityTokenConfig`. In PHP the name is `identityProvider`, and in C# it is `IdentityTokenProvider`. TypeScript has `identityTokenProvider`, while Python has `identity_token_provider`.